Fewer permission prompts in Claude Code are possible when Claude's Bash commands already run inside the sandbox, where the operating system limits what they can do. One of the sandbox modes handles approval for you on the majority of those sandboxed Bash commands, though not on every one, so you are interrupted less often. That mode of Bash sandboxing is named auto-allow, and it is something you choose to turn on.